# Incident Review: Slow Answers in the Research Assistant

**Summary.** Users of our research assistant reported long waits. The feature sends Messages API requests to the Claude API through the Anthropic SDK, and those requests use server tools and MCP connector tools, both of which the API runs.

**What we had.** Only SDK tracing was enabled. This is the kind of OpenTelemetry tracing in which the Anthropic SDK produces the spans, meaning the records of individual steps.

**What it showed.** We could see every Messages API request and its token usage. Claude Platform records those, along with Message Batches API requests, under SDK tracing, API tracing, or both. Claude requests can also appear within an application's own traces, tied to the user or feature behind them, which let us confirm that the slow requests came from the research assistant and not from another feature.

**What it did not show.** Three kinds of work stayed invisible:

- each model run within a request
- server tools
- MCP connector tools

The Claude API performs this work, and it appears with API tracing but not with SDK tracing alone. We knew which requests were slow and could not look at the steps inside them.

**Actions.**

1. Have an Admin enable API tracing, which is supported on the Claude API, and keep SDK tracing on.
2. Use the traces beyond incidents. OpenTelemetry tracing for Claude spans Messages API requests, tool uses, and Managed Agents sessions. Besides debugging failed or slow requests, it supports tracking token spend and latency and building evals from real traffic.